**Is there a separate event type for thinking text in a Claude stream?**

*Q: I've handled plenty of Claude API streams. For summarized thinking I went looking for something at the `event.type` level that means "this is reasoning". What should I match on?*

A: Look one level deeper. Summary text and answer text both travel inside `content_block_delta` events, so `event.type` is identical for the two. The difference is in `event.delta.type`: a `thinking_delta` carries summary text in `delta.thinking`, and a `text_delta` carries answer text in `delta.text`. In the Python SDK, on a stream opened with `thinking={"type": "adaptive", "display": "summarized"}`, you can collect them separately:

```python
summary, answer = [], []
for event in stream:
    if event.type == "content_block_delta":
        delta = event.delta
        if delta.type == "thinking_delta":
            summary.append(delta.thinking)
        elif delta.type == "text_delta":
            answer.append(delta.text)
```